**I administer a server, and a developer forwarded me a Claude Desktop message asking me to "let Claude's server run". What exactly do I need to allow?**

The SSH user must be able to run programs from `~/.claude/remote` on your host. The message `Ask <host>'s administrator to let Claude's server run` appears in Claude Desktop SSH remote sessions with one of two codes, which the developer can read under **View details**.

A home directory mounted `noexec` can cause either code. For `[SERVER_NOT_RUNNABLE]`, security software on the host is another cause. For `[SETUP_DIR_NOEXEC]`, a restricted login shell is another cause. Ask which code appeared, then check the mount and the cause that matches it.